# Worked example: previewing a frontend and an API in Claude Desktop

A developer starts a Code tab session in Claude Desktop on a folder called `shop`. The frontend has its own dev server in the subfolder `web`, and the API is a standalone script, `server.js`, at the top of `shop`.

Claude detects dev server setups and saves the result in `.claude/launch.json` at the root of the selected folder. Preview treats that folder as its working directory, so the server inside `web` isn't found automatically. The developer could open a session in `web` directly, but wants both servers in one session and adds the configurations by hand:

```json
{
  "version": "0.0.1",
  "configurations": [
    {
      "name": "frontend",
      "runtimeExecutable": "npm",
      "runtimeArgs": ["run", "dev"],
      "cwd": "web",
      "port": 3000
    },
    {
      "name": "api",
      "program": "server.js",
      "port": 4000
    }
  ]
}
```

The `configurations` array accepts several entries, each with a unique `name`. For the frontend, `runtimeExecutable` is the command and `runtimeArgs` supplies its arguments, which gives `npm run dev`. The `cwd` value is relative to the project root. The API entry omits `cwd` and therefore gets the default, the project root, which `${workspaceFolder}` would name explicitly.

The API uses `program`, which runs a script with `node`. Flags for the script would go in `args`, a field that is used only when `program` is set.

`port` states where each server listens and defaults to 3000, so the API entry spells out 4000. Two optional fields are unused here: the boolean `autoPort`, which governs port conflicts, and `url`, which replaces `http://localhost:<port>` as the address the preview opens.